**The `mcp-inspector` launcher**

`mcp-inspector`, the binary of the Model Context Protocol (MCP) Inspector, is a launcher. It reads its own flags and hands every remaining argument to one of three clients: web, CLI, or TUI. The clients do not share a single flag set. Each one defines its own options, so an option accepted by one client may be unknown to another. `--method` is an example: only the CLI client defines it.

```bash
mcp-inspector --cli node build/index.js --method tools/list
```